**Q: I'm new to this. I ran Reciprocal Rank Fusion on my search results and now every chunk has a number. Is a big number good or bad, and what does it represent?**

Bigger is better: a higher RRF score marks a more relevant chunk. To get the final ranking, sort the chunks by RRF score with the highest first.

The number summarizes how well a document ranked across all of your search systems. Claude Academy's "Claude with Amazon Bedrock" course uses Reciprocal Rank Fusion (RRF) in a hybrid RAG pipeline to merge results from vector (semantic) search and BM25 (keyword) search. Instead of trusting any single scoring method, RRF looks at each document's position in every result list and builds one unified ranking from those positions.